A mid-conversation system message is a system instruction that you insert after a Claude conversation has already begun. It leaves the top-level system prompt unchanged, along with the cached prefix that precedes it. Claude Platform also has a short-lived variant, the turn-scoped system message. That variant applies only until the next user message. Afterward it stays in the history, but it renders nothing and costs no input tokens.